**Facilitator vs. Maintainer in an MCP Working Group: what's the difference, and do we need both?**

The difference is official standing. In SEP-1302, the Model Context Protocol governance proposal created on 2025-08-05, a Facilitator is an informal role held by someone who shepherds the group or speaks for it. A Maintainer is an official representative from the MCP steering group.

Not every group is required to have a Maintainer, and the Working Group creation template marks that field as optional. Both roles carry the same core responsibility: organizing the Working Group so that it meets its expectations. SEP-1302 is Final and preserved as a historical record of the design as accepted.